Voice Attributes is one of the guideline sections scored in the Brand Voice plugin, a Tribe AI plugin for Claude Cowork that generates brand guidelines. Its confidence scoring guide rates this section High when the attributes appear in the official brand guide and are also demonstrated in templates or calls. The rating is Medium when the attributes appear in one document type only or are inferred from multiple conversations. It is Low when they are inferred from a single source or from indirect evidence.